**Our gateway is slow to list models when Claude Code starts. Can I give it more time?**

You can. When `CLAUDE_CODE_ENABLE_GATEWAY_MODEL_DISCOVERY` is on, Claude Code makes a model discovery request to your gateway's `/v1/models` endpoint at startup, and that request times out after `3000` milliseconds by default. If your gateway takes more than three seconds, raise the limit with `CLAUDE_CODE_GATEWAY_MODEL_DISCOVERY_TIMEOUT_MS`, available in Claude Code v2.1.269 or later. This allows ten seconds:

```bash
export CLAUDE_CODE_GATEWAY_MODEL_DISCOVERY_TIMEOUT_MS=10000
claude
```

Write the value in milliseconds using plain digits only. Setting `0`, a negative number, or any other spelling such as `10s` leaves you on the `3000` default.